**Recognizing a Connector Request in JSON**

A Claude API response shaped like the following example, shown here without its two nested objects `directory_connector` and `resolved_by`, describes the member requests for one directory connector:

```json
{
  "blocked": true,
  "connector_id": "connector_id",
  "created_at": "2019-12-27T18:11:19.117Z",
  "latest_requested_at": "2019-12-27T18:11:19.117Z",
  "resolution_id": "resolution_id",
  "resolved_at": "2019-12-27T18:11:19.117Z",
  "status": "approved",
  "type": "connector_request"
}
```

The `"approved"` status is one example value, and `blocked` holds a boolean. This is the sample 200 body of Get Connector Request, an endpoint of the Connectors API, which is in beta and limited to Claude Enterprise organizations.